`status` and `rating` are two of the nine fields on a control object in Security posture results from Claude Platform's Compliance API. `status` states why the control got its result, and `rating` is that result, determined by `status`. The two can differ in wording: `failed_check_accepted_risk` as a `status` comes with `passed` as its `rating`. The remaining fields in each `controls[]` entry are `id`, `display_name`, `section`, `setting_name`, `current_value`, `desired_state` and `attestation`.